**Worked example: correcting three numbers in a growth pulse**

Anthropic's small-business plugin includes a growth-pulse skill, whose gotchas file gives Claude bad and good versions of lines in an owner's growth report. Three of those corrections are worked through here.

*Revenue.* The flawed draft says "Revenue — USD 214,000", a total that adds open deals from the CRM (the customer relationship management system) to real invoices. Weighted pipeline is a forecast, and it reads as money in the bank when it sits beside real revenue in the same format. The corrected version separates the two:

```
Revenue — USD 86,400 (invoiced)
Pipeline — USD 128,000 open, weighted USD 41,000 (forecast, not booked)
```

The forecast label is required every time, because owners plan hiring off these numbers.

*Trend.* "Revenue up 12%. Growth engine is healthy." suggests broad health. The skill has Claude always test whether the trend survives once the top mover is removed. Here it does not:

```
Revenue up 12%, but entirely from one product — the summer bundle, up USD 9,800.
Every other product is flat or down. The headline is real; the breadth isn't.
```

A business whose growth rests on one product is more fragile than its headline figure suggests.

*Lead count.* The ad platform claims 60 conversions, while the CRM shows 41 leads. The gotchas file treats this disagreement as normal, since the two systems use different attribution windows and different definitions. Reporting 60 because it is the bigger number misleads the owner. The corrected line reports both figures, names the 19-lead gap, and states that it uses the CRM number because that is what the team actually worked.